Grace leads support engineering for a webinar-style training product built on Zoom's prebuilt video interface. She wants her team to sort incoming tickets by likely cause before escalating them to developers.

The fast decision tree in the Zoom plugin's UI Toolkit runbook (anthropics/knowledge-work-plugins) maps three symptoms to causes. When a session won't join, the suspects are an invalid or missing JWT, the Video SDK token, or bad session config. When the UI is partially broken, the suspects are missing CSS or unsupported feature config. When the app works locally but fails in production, the suspect is a basePath or proxy mismatch, where basePath is the URL prefix the app is served under. Grace's team can tag each Zoom UI Toolkit ticket with one of these three branches.